Joining a Zoom meeting through Meeting SDK Component View requires a `signature` and an `sdkKey`, and the example code in the Zoom plugin's "Custom Meeting UI (Web)" guide obtains both from the backend with `const { signature, sdkKey } = await res.json();`. If `res.ok` is false, the code stops earlier and throws an error whose message is `signature_fetch_failed:${res.status}`. The request that produces `res` is a POST with the body `JSON.stringify({ meetingNumber, role: 0 })`, sent to the endpoint `/api/signature`.